Which meetings Claude can see is settled by the access a user already has in Fireflies: a meeting the user cannot access is not visible to Claude either, since existing permissions carry over. The user's plan matters too, as some tools depend on it. Both conditions are stated for the Fireflies connector listed in the Claude marketplace.